An agent written with the Claude Agent SDK may pick up CLAUDE.md files, `.claude/` skills, agents, and commands, and user, project, and local settings even though its code never asked for them. That is the default behavior of `query()`, which reads what the Claude Code CLI reads from the filesystem unless told otherwise. The cause is an omitted `settingSources` option (`setting_sources` in Python), which counts as all three sources:

```typescript
options: { settingSources: ["user", "project", "local"] }
```